When Claude studies PNG images of a PDF's pages to determine each form field's purpose, FORMS.md in the research-agent pdf skill (anthropics/claude-agent-sdk-demos) says the field bounding boxes must be converted from PDF coordinates to image coordinates. In the PDF system, y=0 marks the bottom of the page, and each box is listed as [left, bottom, right, top]. These boxes are the `rect` values produced by the script `extract_form_field_info.py`.